Dana inherited a script at an insurance broker that sorts failed items from bulk Claude jobs by searching the error text for phrases such as "Rate limited". She suspects this homemade approach is fragile.

She is right. In an errored Claude API Message Batch result, the nested error object has two fields with different jobs. `message` is an explanation written for humans, and because its wording can change, code should not match on it. `type` states the broad category of the error and is the field to branch on. In Python, with `item` as one parsed line whose result errored:

```python
err = item["result"]["error"]["error"]
if err["type"] == "rate_limit_error":
    print("rate limited:", item["custom_id"], err["message"])
```

The `message` remains useful in logs that people read.